A wedding videographer finds that a free conversion tool produces glitchy clips, and she pays a technician to sort it out. She wonders whether the tool's makers promised it would work and whether they should cover the bill.

If the tool is under the GNU General Public License version 3 (GPLv3), section 15, "Disclaimer of Warranty," applies. To the extent permitted by applicable law, there is no warranty. Except when otherwise stated in writing, the program is provided "as is" without express or implied warranty, including the implied warranties of merchantability and fitness for a particular purpose. The entire risk as to quality and performance is with the user, who assumes the cost of all necessary servicing, repair or correction. This text appears in THIRD_PARTY_NOTICES.md in Anthropic's anthropics/skills GitHub repository, which reproduces GPLv3 for FFmpeg 7.0.2.